**Seeing the rate limits of a workspace through the Claude API**

To see which rate limits a particular workspace has, a caller of the Claude API's beta organization endpoints sends a `GET` request to that workspace's `rate_limits` path, filling in the workspace's ID where `{workspace_id}` appears:

```
GET /v1/organizations/workspaces/{workspace_id}/rate_limits
```

No `rate_limit_id` is part of this path, unlike the separate call that sets overrides. The endpoint is named List Workspace Rate Limits.